**Could the additional ML-DSA-65 signature on transparency log checkpoints be what trips a signature failure in my `axt-verify` install?**

Only if your release has the ML-DSA-65 key built in. In the Access Transparency transparency log (beta), a checkpoint is the signed statement that commits to the log's entries. Checkpoints signed from February 5, 2027 carry the ML-DSA-65 key's hash in addition to the ECDSA key's.

On a signature failure, `axt-verify` prints the key hash of every signature on the served checkpoint, so the ML-DSA-65 hash will be in that list for those checkpoints. The tool requires a valid signature from every key built into its release. For a release without the ML-DSA-65 key, that hash never explains the failure.